Priya manages the cloud budget for a mid-sized logistics company, and her AWS invoice now has a growing line for Claude. She wants to hear from the people who build the model and the people who run the cloud about bringing that cost down, and she needs a date to put on her calendar.

Anthropic and AWS have scheduled a webinar on that subject, titled "Tokenomics on AWS: Control and optimize your Claude spend." It is set for October 21, 2026, from 10:00 to 11:00 AM PT. Anthropic describes it as a technical session on how to optimize the cost of Claude on AWS. The hour is organized around two before-and-after cost comparisons, one on admin setup for Claude products on Amazon Bedrock and one for builders on the Claude API. Priya blocks the hour and forwards the title to her engineering lead.